**Picking a valid thinking budget when `max_tokens` is 16000**

With `max_tokens` at 16000, a Claude model older than Opus 4.6 and Sonnet 4.6 can be given a thinking budget from 1024 up to 15999. A value of 512 falls under the minimum, and 16000 breaks the rule that the budget stay below `max_tokens`. In the Messages API the chosen number goes into `budget_tokens`, alongside `"type": "enabled"` in the `thinking` object.

```json
"max_tokens": 16000,
"thinking": {"type": "enabled", "budget_tokens": 8000}
```